Latency is defined, for Claude models, as the time needed to process a prompt and generate an output. Factors that can influence it include the size of the model, the complexity of the prompt, and the infrastructure supporting both the model and the point of interaction. On the Claude API it can be reduced by choosing a faster model such as Claude Haiku 5.5, trimming prompt and output tokens, and streaming responses so that output starts arriving before it is complete.